**Matching puzzle: put each value where Claude WIF expects it**

A colleague has configured Workload Identity Federation (WIF), which lets a Kubernetes pod authenticate to the Claude API with its projected service account token. She sends you eight unlabeled values. Decide where each belongs before reading the answers.

1. `fdrl_...`
2. `svac_...`
3. `fdis_...`
4. `wrkspc_...`
5. `00000000-0000-0000-0000-000000000000`
6. `/var/run/secrets/anthropic.com/token`
7. `600`
8. `3600`

**Answers**

1. The `fdrl_` prefix marks a federation rule, the resource that maps a Kubernetes identity to an Anthropic service account. It goes in the pod's `ANTHROPIC_FEDERATION_RULE_ID`.
2. This is an Anthropic service account, which is distinct from the Kubernetes one. It appears in `ANTHROPIC_SERVICE_ACCOUNT_ID` and in the rule's `"target": {"type": "service_account", "service_account_id": "svac_..."}`. The rule links it to a Kubernetes identity of the form `system:serviceaccount:<namespace>:<service-account>`.
3. A federation issuer ID starts with `fdis_`, and the rule references it as `issuer_id`.
4. This workspace ID fits the rule's `workspace_id` and the pod's `ANTHROPIC_WORKSPACE_ID`. The pod variable is required when the rule covers multiple workspaces.
5. Organization IDs are written as UUIDs, so this placeholder belongs in `ANTHROPIC_ORGANIZATION_ID`.
6. The path is the value of `ANTHROPIC_IDENTITY_TOKEN_FILE`. It combines the read-only mount at `/var/run/secrets/anthropic.com` with the projection's `path: token`.
7. In Anthropic's example setup, `600` is `expirationSeconds` on the pod's projected token.
8. The larger number is the rule's `token_lifetime_seconds`, which sits beside `"oauth_scope": "workspace:developer"` and `workspace_id`. Items 7 and 8 are separate settings in separate places, one in the pod spec and one in the federation rule.